A government application that embeds Zoom meetings through the Meeting SDK for Web can be set up either by using a government-specific npm package or by configuring government endpoints in the SDK. Its SDK credentials are obtained by applying at `https://marketplace.zoomgov.com/`. The Zoom plugin in Anthropic's knowledge-work-plugins repository calls that site the ZFG Marketplace, where ZFG stands for Zoom for Government.